# A conversation about an empty chat window

Two engineers are discussing a trip-planning tool that streams answers from `claude-opus-5-6` through the Claude Messages API.

**Ines:** People stare at a blank window while the model reasons. What can we put there?

**Tomas:** It depends on what they should see. To show the reasoning itself, we'd display a summary of the thinking. If we only wanted the notes between tool calls, we'd use progress updates. For a status line during the wait, thinking titles fit.

**Ines:** What is a title, exactly?

**Tomas:** A short line saying what Claude is working on, streamed while it thinks. It's in beta, so we send `thinking-display-titles-2026-12-01` and set `thinking.display` to `"titles"` on the streamed request. Our case matches: we stream, users wait with no text, and they don't need the reasoning.

**Ines:** Could I look for words like "hotel" in a title and switch icons?

**Tomas:** No. Titles can vary in phrasing, in how many there are and in language, so parsing them would break.

**Ines:** And a watchdog that cancels the call when titles go quiet?

**Tomas:** That would cancel healthy requests. Titles can stop before the reasoning finishes. To keep something moving on screen, we add an estimated token count to that same stream.

**Ines:** Since titles are only for display, can I strip them when I send the conversation back?

**Tomas:** Leave the blocks unmodified. They behave like any other `thinking` block, and the normal rules for sending thinking blocks back cover them.